The README of Anthropic's learning-output-style plugin carries a warning before installation: "Do not install this plugin unless you are fine with incurring the token cost of this plugin's additional instructions and the interactive nature of learning mode." The warning names two things to accept. One is the tokens consumed by the added instructions, and the other is learning mode itself, which asks the user for code contributions.